# Worked example: a rename tool for a document editor MCP App

A document editor MCP App needs an app tool, a tool registered in its view (one rendered instance of the UI in Claude) so that Claude can rename the heading on screen. The view's HTML contains `<h1 id="heading"></h1>`. The bundled TypeScript script needs `@modelcontextprotocol/ext-apps` 1.7.0 or later and zod 4.2 or later.

```ts
import { App } from "@modelcontextprotocol/ext-apps";
import { z } from "zod";

const app = new App({ name: "Editor", version: "1.0.0" });

const renameTool = app.registerTool(
  "rename_heading",
  {
    title: "Rename heading",
    description: "Replace the heading of the document that is open in this view.",
    inputSchema: z.object({ heading: z.string().describe("The new heading") })
  },
  async ({ heading }) => {
    const el = document.querySelector("#heading");
    if (el) el.textContent = heading;
    return { content: [{ type: "text", text: "Heading is now " + heading + "." }] };
  }
);

await app.connect();

function onDocumentClosed() { renameTool.disable(); }
function onDocumentOpened() { renameTool.enable(); }
```

**Name.** `rename_heading` fits the rule: letters, digits, `.`, `_`, and `-` only, 128 characters at most, and no duplicate in the view. Claude doesn't receive a tool whose name violates it.

**Description.** The opening line is a complete instruction. In a tool listing, Claude sees the name and that first line, up to 200 characters, and the rest comes only when it looks the tool up.

**Scope.** The handler edits the heading in its own view and nothing else. A conversation can hold two views of the editor, and any single call from Claude reaches one of them.

**Handle.** `renameTool` keeps the value that `app.registerTool` returned. The editor's own code calls the last two functions, so the tool is disabled while no document is open. The handle also offers `update()` and `remove()`. A tool needed after `connect()` is added with another `app.registerTool` call.